A report to Anthropic about a particular Claude API request should include that request's ID, a value that looks like `req_018EeWyXxfu5pfWkrYcMdjWG`. The ID arrives in the `request-id` response header, and the Anthropic Python SDK copies it onto the object that most methods return. After a call to `client.messages.create()` on an `Anthropic` client, it is read from the `_request_id` property:

```python
message = client.messages.create(...)
print(message._request_id)
```